During code review, Dmitri spots two similar strings in a colleague's Python setup for a Claude support agent that summarizes its own history. One has hyphens and one has an underscore, and he suggests merging them into a single constant.

They have to stay separate. Native compaction in the Claude API, which replaces a long conversation with a summary, involves two identifiers that share the digits 2026, 01 and 12 but differ in spelling. The beta is `compact-2026-01-12`, written with hyphens, and it goes in the `betas` list. The context edit's type is `compact_20260112`, with one underscore and the digits run together, and it goes in the `edits` list of `context_management`:

```python
betas=["compact-2026-01-12"],
context_management={
    "edits": [
        {
            "type": "compact_20260112",
            "trigger": {"type": "input_tokens", "value": 180_000},
        }
    ]
},
```

The two are used together.